Rate limits on the Zoom REST API depend on the plan, according to the Zoom plugin's REST API reference skill. An integration therefore needs to know the limits for its plan and have a way to retry and queue requests. Those three subjects, limits by plan, retry patterns and request queuing, are handled in `concepts/rate-limiting-strategy.md`. The skill containing that file is `build-zoom-rest-api-app`, part of the partner-built Zoom plugin for Claude in Anthropic's knowledge-work-plugins repository.